**Troubleshooting: MCP request rejected with `-32020` (`HeaderMismatch`)**

*Symptom.* A Model Context Protocol (MCP) client using the Streamable HTTP transport, protocol version 2026-07-28, gets HTTP `400 Bad Request` and a body like this:

```json
{
  "jsonrpc": "2.0",
  "id": 1,
  "error": {
    "code": -32020,
    "message": "Header mismatch: Mcp-Name header value 'foo' does not match body value 'bar'"
  }
}
```

*Meaning.* Every server that processes the message body MUST confirm that header values agree with the matching body values, decoding Base64-encoded ones first. If any check fails, it MUST reject the request with status 400 and JSON-RPC code `-32020`, named `HeaderMismatch`.

*Check for a missing parameter header.* A server marks a tool parameter with `x-mcp-header` in the tool's `inputSchema` to have it mirrored into `Mcp-Param-{Name}`. When the call supplies a value for that parameter, the client MUST send the header and the server MUST validate it against the body. A client that puts the value in the body but drops the header is non-conforming, and the server MUST refuse the request.

*Check letter case.* Header values are case-sensitive, so `Mcp-Method: Tools/Call` does not match a body whose `method` is `tools/call`. Header names behave differently: RFC 9110 makes them case-insensitive, and clients and servers MUST compare them that way. A conforming server treats `mcp-method` and `Mcp-Method` as the same header.

*Recover from a changed schema.* If the rejection came from required `Mcp-Param-*` headers that were missing or disagreed with the body, the client SHOULD call `tools/list` to see whether the tool's `inputSchema` has changed. It then retries the original request with the appropriate headers.